**Questions and answers: private information in Claude Duet**

Claude Duet is Anthropic's agent that reads email, sends messages and makes purchases for a user.

*Will it mention my health or finances to other people?*
Only if you've explicitly approved it. Such details fall in the tier that Anthropic calls "Needs consent to share". Your own request counts as consent, and Anthropic's example is "send a note to my dentist about my tooth pain", which generally won't need additional approval.

*What happens when the check for sensitive information blocks a draft?*
Claude Duet can choose to write a version that leaves the sensitive information out and pass it to you for approval.

*Is that check always right?*
No. Anthropic says the safeguards will occasionally miss something or flag a harmless message. For that reason they work together with the approval mechanisms, and Anthropic expects to continue iterating on the classifier as it learns more about how people use Claude Duet.

*Does a merchant get my card number?*
Purchases are paid with a one-time card from a wallet like Link from Stripe, restricted to that merchant and amount. You see the item and the total, then approve in your Link app. Paid this way, your real card number isn't shared.

*If I disconnect an app, is its information gone?*
Not by that step alone. Disconnecting ends new access from that moment and deletes Claude's copy of the sign-in token, but what Claude Duet already learned remains until you delete your Claude Duet data. To cancel the access at the service as well, remove Claude in that service's settings for connected apps.

*Are my connections managed separately from Claude's?*
Apps connected to Claude carry over to Claude Duet, and switching one off in one place switches it off in both.